When several sessions assume one IAM role, a listing of Amazon Redshift Data API statements includes statements from all of them by default. A caller that wants only what the current IAM session ran must narrow the `ListStatements` request. Anthropic's claude-tag-plugins repository, in its redshift-api skill, identifies the field for this as `RoleLevel`, which is `true` unless the caller sets it to `false`:

```json
{"Status": "ALL", "RoleLevel": false}
```